**Q: I opened Claude Code in VS Code to clean up old sessions and can't find "Delete session" anywhere. There's also a new model label under the input box. What changed?**

Both changes came with Claude Code 2.1.257. The VS Code extension replaced "Delete session" with "Archive session". Archived sessions move to a collapsible "Archived sessions" group at the bottom of the session list, and an Unarchive action brings them back. The label that you noticed is the model pill in the input footer. It shows the current model and opens the model picker, with an Effort row and a "More models" page.